**I made a Cowork plugin that only some colleagues will care about. Can it be offered to the company without landing on everyone's setup?**

Yes, the option for that is "Available to install." A Claude Cowork plugin published this way appears in the company Directory, and people can install it if they want it.

The setting is chosen by the owner of your organization's private marketplace, the admin-managed catalog of company-approved plugins, at the time they publish. It is the opt-in choice among three. The other two put the plugin in place for people: "Installed by default" installs it for everyone but lets them turn it off, and "Required" installs it and keeps it on.